**I'm new to Claude plugins. Am I right that No Cows doesn't have to be installed by each of us separately, and that one install by our admin is enough?**

Yes, that matches what the No Cows listing in the Claude plugin marketplace says. Its wording is "Your admin installs it once; everyone has it." The installation is the admin's job and happens a single time. After that, everyone has the plugin, which brings the no-cows board into Claude through the no-cows MCP connector.